A birdwatching app restricts its browsing agent to three sighting-report sites, yet the network logs show connections to hosts that nobody approved. The developer retests her allowlist function and finds no bug.

The function is a URL policy for the beta browser toolset in the Anthropic Python and TypeScript SDKs, passed as `url_policy` (TypeScript: `urlPolicy`). The SDK hands it only the URL in a `navigate` call. After an approved page loads, several routes lead elsewhere unchecked: an image or script on the page, a redirect, a link Claude clicks, or a form Claude submits. Any of them can reach a host that the policy would have refused.

Egress rules, meaning outbound network limits on the browser's container, block those hosts. She should allow outbound connections only to what the task needs. A request hook in the driver can add a check, though it doesn't see every request.